A chess-coaching site has a collapsible panel labeled "how the coach got there." With Claude Opus 5.6 behind it, the move advice arrives fine, but the panel is blank even though the model reasons on every request.

The cause is the `display` setting inside the Claude API's `thinking` parameter. On Fable 5/5.1/5.2, Mythos 5/5.1/5.2, Opus 4.7+ and Sonnet 5+, it defaults to omitted, which leaves the thinking text empty. Readable thinking is opt-in, requested with `"display": "summarized"`. In the Python SDK:

```python
response = client.messages.create(
    model="claude-opus-5-6",
    max_tokens=16000,
    thinking={"type": "adaptive", "display": "summarized"},
    messages=[{"role": "user", "content": "Is 1. e4 e5 2. Qh5 a good opening?"}]
)
```

The panel can then show `block.thinking` from each block in `response.content` whose `type` is `"thinking"`.